The Cypress plugin for Claude, listed in the claude.com marketplace, bundles six skills. They are `cypress-author`, `cypress-cloud-cli`, `cypress-cloud-mcp`, `cypress-docs`, `cypress-explain` and `cypress-tap`. Each name begins with the `cypress-` prefix, and two of them, `cypress-cloud-cli` and `cypress-cloud-mcp`, deal with Cypress Cloud data. Besides these skills, the plugin includes a Cypress Cloud connector that connects to `mcp.cypress.io`.